A treasury manager relies on a forecast's cash figures and asks which numbers on the cash flow tab should match numbers elsewhere in the workbook.

Seven ties make up the cash flow integrity checks in the 3-statement-model skill, from the model-builder plugin in Anthropic's financial-services repository. Each compares a cash figure or cash flow line with its counterpart:

- Cash flow ending cash equals balance sheet cash.
- Monthly closing cash equals annual closing cash.
- Cash flow net income equals income statement net income.
- Depreciation and amortization (D&A) ties to its schedule.
- Stock-based compensation (SBC) ties to the income statement.
- Changes in accounts receivable, inventory and accounts payable tie to the working capital schedule.
- Capital expenditure (CapEx) ties to the DA (depreciation and amortization) schedule.